Plugins that stop working in Claude Cowork and the Code tab of Claude Desktop from November 30, 2026 onward can be traced to an organization-level switch on Team and Enterprise plans: Skills being disabled. Since skills are being packaged into plugins, leaving Skills off blocks plugins in the desktop app as well. This Skills-off rule mirrors the behavior that Claude web and Claude Code had before the change.